Oskar operates overnight research jobs for a consultancy. His client code keeps every message from the start of a run and sends the whole list on each call. The longest jobs produce enormous uploads, even though the API has been summarizing the conversation along the way.

With server-side compaction in the Claude Messages API (beta `compact-2026-01-12`), the summary arrives as a content block of type `compaction`. The server has already discarded the history that precedes the most recent such block. Resending that history is pure overhead, and on long runs it can exceed the 32 MB request-body limit.

Oskar should trim his message list on the client after each response, dropping whatever comes before the latest `compaction` block. The Claude Cookbook's Python agentic search harness does this on every turn, while keeping the first message, the original user prompt, so that the request still starts with a user turn.